Gardeners using a plant-care assistant on Claude Opus 5.6 wait too long for simple watering advice. The developer tried switching reasoning off with `"type": "disabled"` and got a 400 error, because Claude Opus 5.6 rejects that value.

Two separate Claude API settings are involved. The `thinking` field sets whether Claude thinks in thinking blocks. Effort, at `output_config.effort`, sets how much work goes into the whole response. For lower cost or latency, effort is the setting to change: lowering it scales down the entire response, thinking included.

```json
{"output_config": {"effort": "low"}}
```

The same app has a screen for diagnosing a sick orchard, where more frequent or deeper thinking is wanted. There the order is to raise effort first and then steer thinking from the prompt.